**Q: Apart from the Foldseek ones, which tools does the mgdb plugin give Claude?**

The mgdb plugin, which lets Claude read a database of proteins from genomes and metagenomes in public archives, lists these fifteen tools besides its Foldseek- and AFDB-named ones, grouped here by name:

- `search_fast`
- `expand_clusters`, `expand_uniref50`
- `protein_hash`, `protein_get`, `protein_pfam`, `protein_dnds`, `protein_loci`
- `contig_get`, `contig_samples`
- `sample_get`
- `gtdbvr_get`, `gtdbvr_by_genome`
- `seq_search`, `seq_search_status`

Another seven tools carry `foldseek` or `afdb` in their names, which brings the plugin's list to 22. The access that mgdb grants Claude is read-only.